**My boss said "use Claude to keep junk out of our marketplace listings." What should I search for?**

*I'm a junior dev and don't even know what this kind of task is called.*

The term is content moderation, and Anthropic has a use-case guide with that name. It supplies techniques and best practices for using Claude to perform content filtering, which is the screening job your boss described, and general content moderation more broadly. It belongs to a set of in-depth production guides for building common use cases with Claude, alongside guides on ticket routing, customer support agents, legal summarization and commerce agents. For your listings, open the content moderation guide at https://platform.claude.com/docs/en/about-claude/use-case-guides/content-moderation.